**A soldering station that points at the wrong pad**

On an electronics repair bench, Farah's software photographs a circuit board, asks Claude Haiku 4.5 where a damaged pad is, and moves an on-screen crosshair there. After someone fits a sharper camera, the crosshair starts missing, and no error appears.

Claude Haiku 4.5 is on the standard resolution tier, limited to a 1,568 px long edge and 1,568 visual tokens (28×28-pixel patches). The Claude API downscales images that exceed either limit, and the pixel coordinates Claude returns are relative to the resized image, not to Farah's original.

She can make the problem loud by marking the image block with `"oversized_image": "error"`, using the block's `transformations` field. A too-large image is then rejected with an error rather than resized, which tells her to shrink the photo herself before sending it. Coordinates remain approximate, so she still verifies them.